On Tuesday a dog-walking marketplace replaced the access key for its monitoring tool and forgot to update the copy that Claude uses. For twenty minutes the tool answered `401`. The developer fixed the key and waited for the rejected traces to show up.

They won't be retried. The Claude API's OpenTelemetry export sends spans (records of model requests and tool uses) to a destination, which is your OTLP endpoint plus its authentication settings. It retries a failed delivery only in these cases:

* a `408`, `429` or `5xx` response
* a timeout
* an invalid address
* a connection, TLS or DNS failure

Even then, the retries happen later and only a limited number of times. Other failures, including a `401` from a wrong authentication header, get no retry. Update the destination's header value before the monitoring tool revokes the old key.